Whether a member attaches a file from a mobile app or from Claude Desktop, a chat or project attachment can be sent for the AI security server's verdict, and so can a connector attachment stored as a file, like an image. Chats in the unified Claude experience count. Three caveats remain: plain text or code files read by the app itself are excepted, the new version of projects isn't always checked if at all, and unlisted uploads might skip checking. These rules define the scope of file checks, an Inference hooks beta for Claude Enterprise.